**Q: New to the Claude Agent SDK here. If I put `SYSTEM_PROMPT_DYNAMIC_BOUNDARY` in my system prompt array in TypeScript, will Claude see some odd marker text? And do I need to add newlines between my strings?**

No to both. That marker only tells the SDK where the static, cacheable part of a custom prompt ends and the per-request part begins. The TypeScript SDK removes it while assembling the prompt, so its text never reaches Claude. Strings on the same side of the marker are joined with a blank line between them.

```typescript
systemPrompt: [role, instructions, SYSTEM_PROMPT_DYNAMIC_BOUNDARY, customerContext, ticketContext]
```

This produces two text blocks: `role` and `instructions` separated by a blank line, then `customerContext` and `ticketContext` joined the same way. Outside the Claude API and Claude Platform on AWS, or with pre-release capabilities off, splitting needs Claude Code v2.1.334 or later.